**What does the raw JSON body look like when I ask Claude to summarize only the earlier part of a chat? Is it a separate endpoint?**

It is a regular Messages API request. For keep-tail compaction (beta), which summarizes older turns and keeps recent ones verbatim, the body holds only the older messages plus a `compaction` field:

```json
{
  "model": "claude-opus-5-6",
  "max_tokens": 16000,
  "messages": [
    { "role": "user", "content": "Help me name the main entities in a library app." },
    { "role": "assistant", "content": "Start with Book, Member, and Loan." }
  ],
  "compaction": { "type": "summarize" }
}
```

The turns you want to keep are absent from `messages`. Send the beta header `compact-2026-09-04` with this request, and send it again with the follow-up request that carries the returned block and the kept turns.